**Streaming tool execution and `←←` in Claude Code 2.1.154**

Streaming tool execution became always enabled in Claude Code 2.1.154, released May 28, 2026; it had previously been behind a feature flag. "Always" included sessions with telemetry disabled and sessions on Bedrock, Vertex, and Foundry. The `←←` shortcut, which opens the agents view, began working in those same setups with that version.